**Q: My Claude Code hook only cares about `rm`, but the script starts on every Bash command, even `npm test`. Can I stop that?**

Add an `if` field to the handler. The matcher selects by tool name, and `if` filters more tightly within that selection:

```json
{
  "type": "command",
  "if": "Bash(rm *)",
  "command": "${CLAUDE_PROJECT_DIR}/.claude/hooks/block-rm.sh",
  "args": []
}
```

With `"if": "Bash(rm *)"` in a `PreToolUse` group, Claude Code spawns the handler only when a Bash subcommand matches `rm *`. For `npm test` the check fails and the script is never launched, which saves the overhead of spawning a process. What you're seeing now is the default: `if` is optional, and in its absence each handler in the matched group runs.